Suppose an application calls Claude Opus 4.6 through Microsoft Foundry and its owner later adds Claude Platform on AWS. The string that names the model needs no edit. It would also stay unchanged on the Claude API and on either form of Claude Models on Google Cloud, Google managed or Anthropic managed. Only Amazon Bedrock (bedrock-runtime) calls for a different value. The shared model ID is `claude-opus-4-6`.